Elena's portfolio manager always asks what happens if margins disappoint. Her usual fix is to save three copies of the valuation workbook and overwrite the gross margin figure in each one.

Claude for Excel can build those cases inside a single workbook. It creates best, base and worst scenarios around an assumption range, such as gross margin, and puts them in a new Scenarios tab. This step comes once Elena has signed off on the assumptions. If Claude flagged her 43% out-year gross margin after an earnings call and she has decided to keep it, she types in the Claude for Excel sidebar, with the workbook open:

```
ok keep the 43% — build me best/base/worst around the margin range in a new Scenarios tab
```

The Claude for Excel add-in must be installed. Afterwards she can open her deck in Claude for PowerPoint, where the conversation carries over.